**Q: I'm building a review panel that shows what Claude changed in a file. Does the TypeScript Agent SDK give me a diff after an edit, or do I compute one?**

The `Edit` tool returns the structured diff for you, typed as `FileEditOutput`. It includes `filePath`, `oldString`, `newString`, `originalFile` (a string or null), and the booleans `userModified` and `replaceAll`.

`structuredPatch` is an array of hunks, each with `oldStart`, `oldLines`, `newStart`, `newLines` and `lines`. An optional `gitDiff` adds a `status` of `modified` or `added`, the `additions` and `deletions` counts, and the `patch` text.

```typescript
import type { FileEditOutput } from "@anthropic-ai/claude-agent-sdk/sdk-tools";

function render(out: FileEditOutput) {
  console.log(out.filePath);
  for (const hunk of out.structuredPatch) console.log(hunk.lines.join("\n"));
}
```